`ccr_agent_proxy_rule_created` and `ccr_agent_proxy_rule_updated` are Activity Feed events that Claude Tag records for proxy rules. In these event names, a proxy rule means either a domain entry or the hosts and paths that get a Bundle credential. For a domain entry, both events describe the entry as it is after the change, so their fields show the resulting state. The same events are recorded whether the change came from claude.ai or from the Claude Tag API, which is in beta and available to Claude Enterprise organizations only.